**Q: I assumed a per-message effort change on Claude Sonnet 5.5 affects one turn and then resets. Is that how it works?**

It doesn't reset. Per-message effort, a beta feature for changing how much Claude Sonnet 5.5 thinks partway through a conversation, is sticky: a change stays in force for all later turns until another change replaces it.

To raise effort for a single hard question, you need two changes. Take an interactive session running at `low`:

1. Add a change to `high` before the user's hard problem.
2. Let Claude answer it.
3. Add a change back to `low`.

Leave out step 3 and the conversation stays at `high`. These changes keep the prompt cache, and they need adaptive thinking.